**Storing Claude apps gateway credentials in AWS Secrets Manager**

A JWT signing key, an OIDC client secret and a Postgres URL are the credentials in the example AWS deployment of Claude apps gateway (a sample, not a supported production setup). They live in AWS Secrets Manager as `gateway-jwt-secret` (generated by `openssl rand -base64 32`), `gateway-oidc-client-secret` and `gateway-postgres-url`, and ECS task definitions reference their ARNs. Values typed on the command line are exposed to the process table and audit/EDR logs, so shared or monitored hosts should supply them from a `0600` file when running `aws secretsmanager create-secret`:

```bash
aws secretsmanager create-secret --name gateway-oidc-client-secret \
  --secret-string file://<path>
```